The Zoom Meeting SDK for Web follows a core workflow of three steps. First, the app gets a signature from its backend. Second, it calls `init()` to set up the SDK. Third, it calls `join()` to enter the meeting. Each of the two calls reports its result either through success/error callbacks or by resolving a Promise. The SDK's full-page Client View is the callback-based API, while the embeddable Component View uses Promises, according to the Zoom plugin's `zoom-meeting-sdk-web` skill.

```javascript
await client.init({ zoomAppRoot });
await client.join({ signature, sdkKey, meetingNumber, userName, password });
```